Hana, a video producer helping a developer friend, has been handed a large file of uncompressed frames captured from a Zoom rehearsal at full HD. She just wants to watch it and confirm that the capture worked.

The file, `output.yuv`, came from the Zoom Windows Meeting SDK and contains YUV420 (I420) frames written back to back: brightness plane, then the two color planes. The raw video capture guide in the Zoom plugin for Claude plays it back with ffplay:

```bash
ffplay -f rawvideo -pixel_format yuv420p -video_size 1920x1080 -framerate 30 output.yuv
```

Since the file holds only plane bytes, the command line describes them. `-f rawvideo` marks the input as raw video, `-pixel_format yuv420p` names the format, `-video_size 1920x1080` gives the frame dimensions, and `-framerate 30` sets the playback rate. The command as written applies to frames captured at 1920x1080, which matches Hana's file.